Two engineers at a game studio connect to the same asset server from Claude Code. Kofi can browse the packaged workflows it offers. Hana can't find any way to see them, although the server is connected. She is on Claude Code v2.1.331.

The workflows are MCP skills, which are skills served by a Model Context Protocol (MCP) server. When Hana opens the server's `/mcp` page, she sees a **Protocol** row but no **View skills** option. On v2.1.331, the fix for this combination is to update to Claude Code v2.1.332 or later, because some servers don't list skills to earlier versions.

A missing **Protocol** row would be a separate case. There, the step is to confirm that the server supports MCP revision 2026-07-28 or later, over HTTP or stdio.